The head of a hotel's reservations desk asks how long her agents' phone conversations last on average. An analyst pulls the records from HubSpot and sees a duration of 300000, which looks absurd until he checks the unit.

HubSpot stores phone conversations as `calls` objects, and `hs_call_duration` is measured in milliseconds, so 300000 means five minutes. The HubSpot CRM API reference in the hubspot plugin of anthropics/claude-tag-plugins names six key properties for a call: `hs_call_title`, `hs_call_body`, `hs_call_duration`, `hs_call_direction`, `hs_call_status` and `hs_timestamp`. The analyst can request all of them from the generic v3 object endpoint:

```
GET /crm/v3/objects/calls?properties=hs_call_title,hs_call_body,hs_call_duration,hs_call_direction,hs_call_status,hs_timestamp
```

Anyone logging new calls through `POST /crm/v3/objects/calls` should write the duration in milliseconds too, and must supply `hs_timestamp`, which is required on create.